`VIDEO_SINGLE_INDIVIDUAL_STREAM` is a value for `data_opt` in Zoom Realtime Media Streams (RTMS) that streams a single participant's camera feed. The zoom-rtms skill, part of the partner-built Zoom plugin in anthropics/knowledge-work-plugins, lists it among the March 2026 protocol changes. It carries a limit: only one participant is supported at a time, and each new `VIDEO_SUBSCRIPTION_REQ` overrides the previous selection rather than adding to it.